The example storefronts in Claude for commerce, an open-source blueprint for commerce agents on Claude, all run on fictional data and vary by vertical. Retail covers search, comparison, plans, cart, checkout, and memory over the built-in components. Travel has date-bound inventory and an itinerary component. Telecom has account context, a plan matrix, and server-authored fee disclosures. Entertainment has timed holds, waitlists, transfers, a venue map, and all-in fee disclosures.